One group of endpoints in the Claude Managed Agents beta swaps out the usual header instead of stacking another on top of it. Agents, sessions, environments and vaults use `managed-agents-2026-04-01`, but on memory store endpoints that value gives way to `agent-memory-2026-07-22`, the header that enables Memory Stores. A request to a memory store endpoint must not include both values, since the API answers such a request with a 400 error.